A developer of a plant identification service copied Anthropic's Python vision example and noticed that every run makes two calls about one picture. The code sends the image once as encoded data and again as a web address, and the developer assumed that both steps were required.

They are alternatives. In the Messages API, `base64` and `url` are two source types for an image block, and either one is enough to supply the picture to Claude. Anthropic's example makes two separate requests to show each option, and real code should send only one.

For the plant service, the choice follows from where the photo is. If the code holds the bytes, it keeps the request whose `source` has `"type": "base64"`, `media_type` and `data`. If the photo has a web address, it can keep the request whose `source` has `"type": "url"` and `url`. The other call gets deleted.